**One CA migration guide or several for Claude Enterprise MCP tunnels?**

*I assumed that moving a live tunnel to a new CA is one universal recipe. A teammate disagrees. Who's right?*

Your teammate is. A running Claude Enterprise MCP tunnel moves to a new certificate authority (CA) through one of three procedures, and what you supplied at deployment decides which:

- **No certificate:** "Replace the CA that setup created"
- **A CA and its key:** "Replace your own CA"
- **A server certificate:** "Replace the CA of your server certificate"

The install tool can settle the question for you. Any install made with `kubectl apply` or Kustomize uses the server-certificate procedure and follows its Helm steps.